**Infra requirements for the Claude apps gateway? I'm assuming Anthropic hosts it and we only configure it.**

That assumption is mistaken: the Claude apps gateway is self-hosted, so it runs on your own infrastructure. Anthropic builds and ships the software, and you deploy it as a single stateless container on Linux. A PostgreSQL database backs the container. That one container acts as the control plane for Claude Code in your organization: it holds the upstream credential, authenticates developers against your identity provider, distributes and enforces managed settings, and reports per-user usage to a collector you operate.